After a science exit ticket is sorted, each group of students needs a follow-up action. Those rated "Got it" are connected to the forward standard or to the lesson coming up. "Almost there" calls for a targeted small-group or conferring move that addresses a specific gap. For "Needs re-teaching", the plan names a particular reteach strategy, or raises a Tier 2/3 support flag if the gap persists. Anthropic's `k12-lesson-differentiation` skill puts these three routes in the Next Steps block of its teacher plan.